The IDMP Plugin is a TDengine IDMP plugin listed in the Claude plugin marketplace on claude.com. Its listing describes it as a "TDengine IDMP plugin with packaged skills for discovery, schema inspection, and safe operational workflows." The packaged skills carry names beginning with `idmp-`, such as `idmp-analysis` and `idmp-dashboard`, and each covers one area of IDMP work. The listing offers an "Add to Claude" link for the plugin.